The `-print-env` flag makes the terminal login command of a self-hosted Claude Managed Agents server print a single sign-on token. Give the command either the server's `https://` address or a port forward to `127.0.0.1`. To send requests with the token, such as a request that pauses an agent, use a terminal that points at your server, unset `ANTHROPIC_API_KEY` in it, and set `ANTHROPIC_AUTH_TOKEN` to the printed token.